**Q: We have an internal CLI that spins up dev VMs. Can people launch one straight from Claude Desktop, and will Desktop shut it down when they finish?**

They can launch one. Add an `sshHostCommands` entry that names your command-line tool. When a user selects it, Claude Desktop runs the command on the user's computer, saves an SSH connection to the host that the command prints, and connects. The item is hidden while local sessions are off, and it needs the version and account listed in the settings reference.

Cleanup stays with you. Desktop doesn't stop or delete machines, so each one keeps running, and can keep costing money, until someone deletes it with your tool. A machine also remains if your command made it and Desktop didn't save its host.